A head of finance at a fast-hiring company sees that her three-person team cannot keep checking every expense as headcount climbs. Anthropic's case study on Brex describes an alternative. Brex's AI approach, built with Claude in Amazon Bedrock, enables finance teams to focus on exceptions rather than reviewing everything, which the study calls a trust-based system that scales. Tim Foster, Engineering Manager at Brex, put it this way: "We would rather have people review by exception rather than review as the default." Transactions are still examined, because Brex's AI-driven anomaly detection reviews 100% of them, and employees receive policy guidance before they spend. Under that model, her team's time would go to the exceptions.